An HR coordinator named Sofia uses Claude to rewrite rough job descriptions. Her prompt has instructions, then an old job description with its polished version, then the new draft to be rewritten. Nothing in the prompt says that the old pair is only there as a demonstration.

When a Claude prompt includes examples, meaning sample input/output pairs, the recommended practice is to be explicit about what is being shown. A short introduction does the job:

```
Here is an example input with an ideal response

<sample_input>
[Old rough job description]
</sample_input>
<ideal_output>
[Polished version]
</ideal_output>
```

The opening line states outright that what follows is an example with an ideal response. The XML tags `<sample_input>` and `<ideal_output>` then mark which part is which. Sofia puts that line directly above her pair.